The prompt of `ticket-analyzer`, an example agent in the create-cowork-plugin skill from Anthropic's knowledge-work-plugins repository, casts Claude as a ticket analysis specialist who analyzes tickets for priority, effort and dependencies. It lists four core responsibilities:

```markdown
**Your Core Responsibilities:**

1. Categorize tickets by type (bug, feature, tech debt, improvement)
2. Estimate relative effort (S, M, L, XL)
3. Identify dependencies between tickets
4. Recommend priority ordering
```

The prompt names four ticket types and four effort sizes.